**Per-marketplace updates and accurate context percentages**

Letting one plugin marketplace update automatically while another does not became possible in Claude Code on December 15, 2025, through an auto-update toggle set for each marketplace. A status line that calculates a context window percentage got better data that day too: version 2.0.70 added a field to the status line input named `current_usage`.